Heavy work does not belong inside a callback when programming against the Zoom Video SDK for Linux; it should be handed to a message queue and processed asynchronously. Calling `cleanup()` within a callback is also ruled out. These rules come with a statement about threading: the SDK invokes callbacks on its own internal threads. The video-sdk/linux skill of the partner-built Zoom plugin for Claude lists all of this under the heading Thread Safety.